Samuel looks after lobby kiosks that connect visitors to a receptionist over Zoom. One older kiosk reports 102011, a test unit reports 102012, and a third shows 102014.

The Zoom plugin's troubleshooting guide for the Zoom Windows Meeting SDK v6.7.2.26830 explains all three. Error 102011 means the client version is lower than the minimum required. Error 102012 is the opposite: the client version is higher than the maximum allowed. The guide nonetheless gives both the same solution, which is to download the latest SDK.

Error 102014 has nothing to do with versions. It means the conference token has expired, and the solution is to get a new token. Samuel therefore has an SDK download to arrange for the first two kiosks and a fresh token to obtain for the third.